Carla, a site reliability engineer, would rather have an unattended job skip a risky step than sit for hours waiting for her approval. The job runs in a Claude Desktop SSH session, where Claude Code works on a remote machine.

The `permissions.denyInsteadOfPrompting` key fits. Before starting the session, Carla sets it to `true` in `~/.claude/settings.json` on the remote machine, not on her laptop. Claude Code then denies any step that needs her approval instead of stopping to ask. The remote machine must have Claude Code v2.1.319 or later.

Carla should remove the key when she is back. For as long as it stays in the file, Claude Code goes on denying steps that need approval and omits its question and plan tools. She can combine the key with Auto mode or allow rules, so that more steps are permitted in the first place.